**Members of `browser_toolset_20260801`**

`browser_toolset_20260801`, the browser toolset supported by the Anthropic Python SDK, declares these member tools: `navigate`, `list_tabs`, `new_tab`, `switch_tab`, `close_tab`, `read_page`, `get_page_text`, `read_console`, `read_network`, `find`, `form_input`, `file_upload`, `scroll_to`, `screenshot`, `zoom`, `left_click`, `right_click`, `middle_click`, `double_click`, `triple_click`, `hover`, `left_click_drag`, `left_mouse_down`, `left_mouse_up`, `mouse_move`, `scroll`, `type`, `key`, `hold_key`, `wait` and `javascript_exec`. A driver overrides the ones its backend supports, and each call names its member in the `tool_use` block's `name`.